A data engineer named Tobias is building a dashboard that counts how often models pass a request along within a single turn. He expected one handover marker per response at most, yet one logged response held two and many held none.

Both results are normal for the beta Messages API (`POST /v1/messages`). The marker is the `fallback` content block, which shows where one model's output ends and the next model's begins. A response contains one such block per hop where a preceding model actually ran in this turn and declined. Two declines in a row produce two blocks. When no preceding model ran and declined, the turn has no boundary and carries no block.

Tobias can count `type: "fallback"` blocks to measure in-turn declines. To learn whether a fallback model served the response, he checks `usage.iterations` for a `fallback_message` entry instead.